Estate agents should see a property description appear in a text box as an agent writes it, but the listing app's developer cannot find the words among all the events arriving from the session. On Claude Managed Agents, the agent's text comes in events of type `agent.message`. Such an event does not hold a bare string. Its `content` is a sequence of blocks, and the words are in `block.text` on the blocks whose `type` is `"text"`. The Python SDK loop therefore filters twice, once on the event and once on the block:

```python
with client.beta.sessions.events.stream(session_id=session.id) as stream:
    for event in stream:
        if event.type == "agent.message":
            for block in event.content:
                if block.type == "text":
                    print(block.text, end="", flush=True)
```

The app replaces `print` with whatever appends to its text box, and adds branches for the status events that end the turn.